A front-end developer's React pricing table still runs after the transfer, but he can't nudge a margin by hand. In projects moved from standalone Claude Design to Claude, pages built in React or plain HTML open and run, yet they can't be edited by hand in the Properties or Code panel.

If he can edit the project, he opens the page and clicks "Convert to Artboards"; some pages show "Convert to Slides" or "Convert to Doc" instead. With no button, he asks Claude in a chat to rebuild the page as a new design. Either route makes a new artifact, leaves the page as it is, and counts toward his usage limits. Behavior such as sorting may not carry over, so he should try one page first. The button works best on a computer, in Chrome, Edge, or Claude Desktop.